Wanting a small sample for a demo, a developer at an esports organization on Claude Enterprise asks for 20 members' Claude caps. The terminal scrolls through the entire staff instead.

```python
client = anthropic.Anthropic()

effective_limits = client.beta.organization.spend_limits.effective.list(limit=20)

for effective_limit in effective_limits:
    print(effective_limit.period_to_date_spend)
```

Nothing is broken. When the Python SDK calls the Spend Limits API, `limit` sets the page size and not the total. As the loop consumes results, the SDK fetches further pages, so iteration continues past the twentieth member. The `ant` CLI pages in the same way.

That behavior is what a full report wants, with no paging code to write. For the demo sample, the developer counts rows and breaks out of the loop after 20. The call needs an Enterprise Admin API key with `read:spend_limits`.